`CLAUDE_CODE_FORK_SUBAGENT=0` affects nested subagents, meaning subagents started by another subagent, in the Claude Agent SDK for TypeScript. Version 0.3.328 changed the default for sessions with that value set: a subagent waits for its own subagents. The change was tied to that condition, so it describes sessions where the variable is set to `0`.